# Design note: `ConfigChange` or `FileChanged` in Claude Code

Two Claude Code hook events respond to files that change. Both run a user-defined shell command, but their `matcher` fields select different things.

**`ConfigChange`** tracks changes to settings or skills files during a session. Its matcher names a configuration type, not a path: `user_settings`, `project_settings`, `local_settings`, `policy_settings`, or `skills`. Some changes skip this hook, so a log built on it won't hold every change. This configuration in `~/.claude/settings.json` appends each event to an audit log:

```json
{
  "hooks": {
    "ConfigChange": [
      {
        "matcher": "",
        "hooks": [
          {
            "type": "command",
            "command": "jq -c '{timestamp: now | todate, source: .source, file: .file_path}' >> ~/claude-config-audit.log"
          }
        ]
      }
    ]
  }
}
```

Every event becomes one JSON line with the timestamp, the source and the file path. To test it, leave a session running, edit a settings file in another editor, and open `~/claude-config-audit.log`.

**`FileChanged`** watches files that you name. Its matcher lists filenames separated by `|`, and Claude Code builds the watch list by splitting that value into literal filenames, with no regex evaluation. It suits work that should follow specific files instead of every directory change, such as reloading direnv variables:

```json
{
  "hooks": {
    "FileChanged": [
      {
        "matcher": ".envrc|.env",
        "hooks": [
          { "type": "command", "command": "direnv export bash > \"$CLAUDE_ENV_FILE\"" }
        ]
      }
    ]
  }
}
```

That hook watches `.envrc` and `.env` in the working directory. `CLAUDE_ENV_FILE` is the file that Claude Code runs as a script preamble before each Bash command.